**Decision guide: which UKG Anywhere skill fits the question**

The UKG Anywhere plugin for Claude ships with four skills. The subject of a question indicates which one applies.

*Is the question about a person or a team?* That is the area of UKG Directory, whose identifier is ukg-directory-skill.

*Is it about taking leave?* Time Off & Accruals, identified as time-off-skill, is the match.

*Is it about the asker's own pay?* Employee Pay Statement (employee-pay-statement-skill) applies. It works with the signed-in employee's pay statements in UKG. The view can be the most recent statement, the last N statements, or pay across a month, a quarter, a year or a chosen date range, and totals are available too. Beyond displaying figures, the skill explains what earnings, deductions, taxes and taxable wages on a statement mean.

*Is it about what the company's rules or instructions say?* Search Documents (search-documents-skill) applies. Drawing on the company's policies and published documents, it answers questions about the user's own company policies, procedures and workplace guidance in UKG. Questions on benefits, holidays, expenses, travel, onboarding, IT how-to, and leave and PTO (paid time off) rules are all in range.

Some topics sit near a boundary. A question about a deduction on last month's statement concerns the employee's own pay and fits Employee Pay Statement, while a question about what the company has published on benefits fits Search Documents.

*Is the question how to buy UKG Anywhere?* The plugin's marketplace listing states that UKG customer administrators can request purchase.